**Does sending `workspace_id` on a federation rule update add another workspace?**

It replaces rather than adds. In the Claude API's Update Federation Rule endpoint (`POST /v1/organizations/federation_rules/{federation_rule_id}`), the `workspace_id` body parameter takes the place of the rule's existing single workspace enablement, and the previous workspace is removed. The workspace you name must exist in your organization, or the request fails with a 400.

This parameter doesn't work for a rule that is already enabled for more than one workspace: the request is rejected with a 400. For those rules, use the `/federation_rules/{federation_rule_id}/workspaces` sub-resource instead.